To close out an install, a developer at a meal-kit company plans to wipe every trace of the install credential from the cluster and from `values.yaml`, then mark the credential dead. The company's recipe-sourcing assistant uses an MCP tunnel in Claude Enterprise, deployed with Helm.

Only part of that plan is right. The stored setup token should go first, using the install's own name if it isn't `mcp-tunnel`:

```bash
kubectl -n mcp-tunnel delete secret tunnel-setup
```

This deletes the Secret, yet the token remains valid, and its holder can add or revoke a certificate authority on the tunnel until it is revoked or expires. An Owner has to revoke it under **Setup tokens** on the tunnel's page.

The `certificates.setupTokenSecret` value should stay as it is, because later upgrades and syncs succeed without the Secret. A Docker Compose install skips the Secret and this command.